**We route some tickets to Opus 5.6 and others to Sonnet 5.6. Should the router truncate differently for each, and do they need longer IDs?**

One set of limits serves both. Claude Opus 5.6 and Claude Sonnet 5.6 share a 1M-token context window and a 128K-token max output, and both are Active.

The IDs are `claude-opus-5-6` and `claude-sonnet-5-6`. Neither model has a separate full ID, so these aliases are the complete strings to send to the Claude API. To confirm the limits at runtime, the Python SDK can query the Models API:

```python
for model_id in ("claude-opus-5-6", "claude-sonnet-5-6"):
    m = client.models.retrieve(model_id)
    print(m.display_name, m.max_input_tokens, m.max_tokens)
```

Here `max_input_tokens` is the context window and `max_tokens` is the max output.